**Already installed a Claude Code plugin but skipped its settings. Do I have to reinstall to fill them in?**

No reinstall is needed. A plugin's settings are the `userConfig` options its manifest declares, and you can set them at any point after installation.

Inside a Claude Code session, open the configuration dialog by naming the plugin and its marketplace:

```text
/plugin configure my-plugin@my-marketplace
```

If you'd rather stay in the shell, use `claude plugin configure`. It reports which options still have no value, and it saves values that you pipe to it on stdin. That shell command needs Claude Code v2.1.285 or later.